Code that runs Claude Opus 5 in fast mode on the first-party Claude API sends the `fast-mode-2026-02-01` beta flag in its Messages API requests. That habit does not carry over to Claude Opus 5.5 on Claude Models on Google Cloud (Anthropic managed). Remove the flag and send an ordinary Messages request. The one setting that enables fast mode for this model on this platform is `speed: "fast"`.